Developers who use AWS Ops Agent and AWS Security Agent, and who want to call on them from inside Claude Code, can do this with a plugin from the Claude marketplace. Requests are typed as conversational prompts, so the work stays in the editor. That plugin is named AWS Agents for DevSecOps.